The Economist - Graphs plugin for Claude returns the latest figures from The Economist's Trump tracker, according to its listing in the Claude marketplace. It also analyses trends, with one condition attached: trend analysis applies where time-series data, meaning figures recorded over a run of dates, are available. The figures concern the president's popularity.